Reviewers on Abena's mobile team keep leaving comments like "someone should implement this", and nobody picks them up. She wants such a comment to start the work. The Claude Code GitHub Action does this with a workflow in `.github/workflows/claude.yaml` that listens for `@claude` on PR comments and issue comments:

```yaml
name: Claude Code
on:
  issue_comment:
    types: [created]
  pull_request_review_comment:
    types: [created]
jobs:
  claude:
    if: contains(github.event.comment.body, '@claude')
    runs-on: ubuntu-latest
    permissions:
      contents: write
      pull-requests: write
      issues: write
      id-token: write
      actions: read
    steps:
      - uses: actions/checkout@v6
        with:
          fetch-depth: 1
      - uses: anthropics/claude-code-action@v1
        with:
          anthropic_api_key: ${{ secrets.ANTHROPIC_API_KEY }}
          claude_args: "--max-turns 5 --model claude-sonnet-5"
```

The `if` condition runs the job only for comments containing `@claude`, and `id-token: write` lets the action sign in as the Claude GitHub app. When a reviewer writes `@claude implement the spec in the linked Linear issue` on a pull request, the action picks it up. Claude pushes commits and posts comments describing what it did.